Debugging a sermon-series drafting tool, a developer spots a long unreadable value that came back when Claude Opus 5.5 stopped at its length limit on the Claude API. Hoping to log the half-written paragraph, the developer spends an hour trying to decode it.

That value is the resumption token of Resumable Messages, a beta enabled by `anthropic-beta: resumption-2026-10-08`. The token is opaque: whoever holds it can't read the output in it. Its use is to be stored and sent back with the complete blocks so that Claude continues the turn, and it expires after 24 hours.

The unfinished text is available elsewhere. When a response stops inside a block, `content` leaves that block out, and the client can read it from `incomplete_content` or from the block's stream events. That output can be shown unless the stop is a `refusal`.